**When a Managed Agents session finds skills in my mounted GitHub repo, what does the agent actually see? Also, do I need a different file format than for uploaded skills?**

For each skill that Claude Managed Agents discovers under the repository's root `.claude/skills` directory, the agent sees three things: the skill's name, its description and its path in the sandbox. When a task matches a skill, the agent reads that skill's `SKILL.md` file, plus any scripts or resources shipped with it.

You don't need a new format. `SKILL.md` in a repository follows the same format as custom skills uploaded through the Skills API. All of this applies to repositories mounted with the `github_repository` resource, which is supported in cloud sandboxes only.